**A developer is leaving tomorrow. Do I have to rotate the Claude apps gateway's JWT secret to cut off their access?**

No, offboarding one person happens in your identity provider (IdP). Disable the developer there and revoke their refresh token. The cutoff isn't necessarily immediate: if the IdP refuses their next refresh, their gateway session ends within the `ttl_hours` lifetime, so they may keep access until then. Replacing the whole `session.jwt_secret` value with a new secret, after revoking refresh tokens in the IdP, is the procedure for making everyone sign in again at once, which is far broader than a single departure needs.